**`workspace_created_incomplete` on a Create Workspace request**

`workspace_created_incomplete` tells you that a Claude Admin API Create Workspace request did create the workspace, so the request must not be sent again. It can come back when you create a workspace with an Enterprise Frontier Safeguards (EFS, beta) Google Cloud Storage bucket already attached. That request carries the same settings as an attach, here in Python:

```python
inference_data_privacy={
    "safeguards_storage": {
        "type": "external",
        "external_storage_id": "estrg_01SDCCSbTxrXDpWc1phhtcfK",
    },
    "human_review": {"type": "disabled"},
},
```

Java and PHP spell the name `inferenceDataPrivacy`; C# and Go use `InferenceDataPrivacy`. The new workspace uses EFS even if the organization has Legacy Zero Data Retention (ZDR).